Anthropic's review process for agentic AI use cases assesses risk by asking four questions, as described by Deputy CISO Jason Clinton in his CISO guide to agentic AI:

1. What untrusted content does it ingest?
2. What actions can it take, and on whose behalf?
3. What is the blast radius if it is misaligned?
4. What observability do I have?

Clinton says the four answers together give a picture of the risk.